"The tags of one or more sessions can't be read right now." opens one of the four 503 `overloaded_error` messages from the Compliance API local session endpoints. It indicates that the API is unable to read the tags of a local session, one that runs on a user's machine. Handle it by retrying with exponential backoff, making each wait at least as many seconds as the `retry-after` response header specifies, and keep the `page` cursor at its current value.